`next_page`, `page` and `has_more` handle pagination for List project collaborators in the Claude Compliance API. The response's boolean `has_more` says whether more records exist, and `next_page` (string or null) is the token to send as the `page` query parameter of the following request. The token is opaque: clients should not parse or interpret it, since its format may change without notice.

```bash
curl -G https://api.anthropic.com/v1/compliance/apps/projects/$PROJECT_ID/collaborators \
    --data-urlencode "page=$NEXT_PAGE" \
    -H 'anthropic-version: 2026-10-21' \
    -H "Authorization: Bearer $ANTHROPIC_COMPLIANCE_API_KEY"
```

Here `$NEXT_PAGE` holds the previous response's `next_page` value.